Before a persona can answer anyone, Claude has to be told who that persona is. A thorough write-up states what the character's personality is like, what its background is, and which particular traits or quirks it has. For applications built around a role, this definition of role and personality goes in the system prompt, which gives consistent responses a strong base to build on.